"Claude for Nonprofits: Moving Your Workflow Beyond Chat", Anthropic's webinar on Projects, Skills and Connectors, finishes its hands-on portion with an exercise for attendees. Each person opens their own Claude and pastes in a copy-paste prompt that the session provides. That prompt looks at the attendee's own Claude usage and tells them which of their workflows to move past chat first.